# Choosing a tunnel API: the deprecated Admin API endpoint or `/v1/tunnels`

The Claude Admin API registers a public CA certificate for an MCP tunnel through `POST /v1/organizations/tunnels/{tunnel_id}/certificates`. That endpoint is deprecated, and its replacement is `/v1/tunnels` on the Claude API. The right choice depends on whether the integration already exists.

**Building something new.** Use `/v1/tunnels`. Send the header `anthropic-beta: mcp-tunnels-2026-06-22` and authenticate with a WIF token that carries the `workspace:manage_tunnels` scope.

**Maintaining an existing integration.** Code that calls the Admin API endpoint keeps working during the migration window, using the `mcp-tunnels-2026-05-19` header and the `org:manage_tunnels` scope. After the window, the endpoint will be removed, so such code needs to move to `/v1/tunnels`.

| | Deprecated Admin API endpoint | Replacement on the Claude API |
|---|---|---|
| Path | `/v1/organizations/tunnels/{tunnel_id}/certificates` | `/v1/tunnels` |
| `anthropic-beta` value | `mcp-tunnels-2026-05-19` | `mcp-tunnels-2026-06-22` |
| Scope | `org:manage_tunnels` | `workspace:manage_tunnels` |
| Meant for | Existing integrations, during the migration window | New integrations |

The two beta values differ only in their dates, which makes them easy to confuse. The value ending in `05-19` belongs to the older Admin API endpoint, where it is mandatory because that endpoint is in beta. The `anthropic-version` header on the same endpoint is optional. The value ending in `06-22` goes with `/v1/tunnels`. The scopes differ in their prefix as well: `org:` for the deprecated route and `workspace:` for the new one. A migration changes the path, the beta header and the scope.